Setup commands defined in a repository's configuration are run by Claude when it prepares the environment of a Claude Code cloud session, a session that works on a GitHub repository in a cloud virtual machine. These commands cover things such as installing dependencies, setting up databases, or any other initialization steps that the project needs.